Elena sells a supply-forecasting tool to companies that each buy cloud services from a different vendor: some AWS, some Google Cloud, some Microsoft. The tool relies on giving Claude a fixed token allowance for reasoning, and she needs to know where that works before signing new customers.

The feature is extended thinking, thinking type `"enabled"` with `budget_tokens`. It is listed as stable on the Claude API, Amazon Bedrock, Amazon Bedrock (`bedrock-runtime`), Claude Platform on AWS, Claude Models on Google Cloud (Anthropic managed), Claude Models on Google Cloud (Google managed), and Microsoft Foundry. All three vendor groups are covered.

Platform status is separate from model support. Elena still needs a model that accepts extended thinking, such as Claude Opus 4.5 or Claude Haiku 4.5. The feature itself is deprecated, and such requests migrate to adaptive thinking and effort.